A Java warehouse logistics service sometimes gets a reply from Claude that it wants to throw away and request again under different settings. The developer has been copying the conversation into a separate list so that the bad reply can be removed by hand.

The Java SDK's tool runner, a beta helper that runs tool calls and normally appends each tool-call turn to the history, already supports this. `runner.params()` reads the current parameters, and `runner.setNextParams()` replaces them for the next iteration. Calling `setNextParams()` inside the loop has three effects: the automatic append is skipped, the message just yielded is discarded, and the next iteration sends the new parameters unchanged.

```java
runner.setNextParams(runner.params().toBuilder()
    .maxTokens(2048)
    .build());
```

Because the messages are carried over from `runner.params()`, the same conversation prefix is resent. The call belongs behind a condition, so that ordinary turns let the loop finish.